**Switching the file store from S3 to GCS: can I just change `backend` and leave the rest?**

No. In the server values file for self-hosted Claude Managed Agents on Kubernetes, `server.config.files.store` names a `backend` and then nests that backend's settings under a key of the same name. The fields also differ per cloud: `s3` takes `bucket` and `region`, `gcs` takes `bucket`, and `azure` takes `account` and `container`. The three possible values of `store` are:

```yaml
# Amazon S3
store: {backend: s3, s3: {bucket: <bucket>, region: <region>}}
# Google Cloud Storage
store: {backend: gcs, gcs: {bucket: <bucket>}}
# Azure Blob Storage
store: {backend: azure, azure: {account: acmecmafiles, container: files}}
```

For your move, replace the whole `store` value with the `gcs` form. The Files API that uses this store is in preview.